**"This connector is provided by a plugin, and you can't sign in to it here."**

Claude Desktop on 3P (third-party) shows this message when the entry for a plugin's remote MCP server uses a placeholder or `headersHelper`. Versions before Claude Desktop 19.28495.1 word it with "cannot" instead of "can't". If Claude can't use the server, the administrator replaces it with a managed MCP server, meaning an entry in `managedMcpServers` that has the same `url` or name.